**Reminders that vanish after a restart**

Priya, a release manager, built a small reminder list that opens in a pane inside Claude Code. Adding and deleting items works, but the list is empty every morning even though her code saves it.

Her tool is a Claude Code mod, a plugin whose code draws interface through a `ui.render` hook. Her callbacks already follow the usual cycle: change the data, ask for a redraw, save to `$.store`.

```javascript
notes = [...notes, value.trim()]
$.ui.invalidate('ui.render')
await $.store.set('notes', notes)
```

The gap is that saving never loads anything back. To restore the list in the next local session, the mod has to read it in a `session.start` hook:

```javascript
on('session.start', async ($, e, next) => {
  notes = (await $.store.get('notes')) ?? []
  return next(e)
})
```

The `?? []` default covers a key that has no saved value, since `$.store.get` then resolves to `undefined`.